Say a client was partway through executing a tool call for a Claude Managed Agents session when its stream dropped. The history read on reconnect shows that call with no result yet, so history alone would suggest running it. The client's own record of started calls prevents the repeat. The rule has two exclusions and one duty: leave alone any call with a result, leave alone any call recorded as started, and answer the rest found through `events.list()`. Async tools come with separate guidance for reconnecting.